**Python beginner here. I want one line per run showing whether my scheduled agent started. Do I need an if/else for successes and failures?**

A single `or` covers both cases. With the Python SDK for Claude Managed Agents (beta; the SDK sets the `managed-agents-2026-04-01` header for these calls), loop over the deployment runs, the records written for every trigger attempt:

```python
for run in client.beta.deployment_runs.list(deployment_id=deployment.id):
    print(run.created_at, run.session_id or run.error.type)
```

A successful run has a `session_id`, so the line shows its timestamp and that ID. On a failed run `session_id` is null, so Python falls through to `run.error.type` and prints why session creation was rejected, such as `environment_archived_error`.